Programmatic tool calling on the Claude API is not eligible for zero data retention (ZDR). The reason lies in how the feature is built: Claude writes code that calls your tools, and that code runs in code execution containers. Data in those containers is retained for up to 30 days, which is why the feature falls outside ZDR.